**How a self-hosted Managed Agents server prices a session**

For session budgets, a self-hosted Claude Managed Agents server computes cost from token prices and an hourly runtime price. Token prices are US dollars per million tokens, with separate `input` and `output` figures per model ID. They start at Anthropic's list prices as of the server's release, and overriding one model leaves the rest at their defaults. Running time is priced at `"0"` US dollars per hour by default. The hourly rate is `pricing.session_runtime_per_hour` (`CMA_PRICING__SESSION_RUNTIME_PER_HOUR`), and the token prices are in the file-only map `pricing.models`.